**Filling in a deployment's settings file without a URL**

When a team prepares the environment for a Ruby service on Claude Models on Google Cloud (Anthropic managed), the list has no entry for a hand-written endpoint, because the beta SDK client works out the address itself. What it draws on is a Google Cloud project ID, a workspace ID and a location. The first goes in `ANTHROPIC_GOOGLE_CLOUD_PROJECT` and the second in `ANTHROPIC_GOOGLE_CLOUD_WORKSPACE_ID`. The third, `ANTHROPIC_GOOGLE_CLOUD_LOCATION`, is already `global` by default and should not be changed.

```ruby
client = Anthropic::GoogleCloudClient.new
```